**Create App Integration: the Okta application for Claude SSO**

Create App Integration is the Okta Admin console action that creates the application used for Claude single sign-on (SSO). It is the first Okta step for Team plans, Enterprise plans, and Console organizations:

1. Go to Applications → Applications → Create App Integration.
2. Choose the SSO method, either "SAML 2.0" (recommended) or "OIDC."
3. Name the app "Claude" and click "Next."